Every morning a support lead pastes the same triage instructions into Claude Code, followed by a customer's complaint. She wants to save the instructions once and supply only the complaint each time.

A Claude Code skill with the `$ARGUMENTS` placeholder does this. When the skill is invoked, `$ARGUMENTS` expands to the full argument string, exactly as typed after the command.

```yaml
---
name: triage
description: Triage a customer complaint
---

Classify this complaint and suggest an owner:

$ARGUMENTS
```

Typing `/triage export button hangs on large files` places that whole phrase where `$ARGUMENTS` stands.

Her text survives even if she forgets the placeholder. When no placeholder in the skill content receives an argument, Claude Code appends the arguments as `ARGUMENTS: <value>`. Writing `$ARGUMENTS` herself lets her choose where in the instructions the complaint appears.